Lena leads an enablement group at a marketing agency. She wants her monthly slide to show activity around the reusable know-how her group packages for Claude and around the things colleagues build with it, and she writes Go well enough to script the export.

The organization analytics in the Anthropic Go SDK cover both topics with beta methods, one for skills and one for artifacts.

```go
// client is the SDK client, ctx is a context.Context
// skillQuery is an anthropic.BetaOrganizationAnalyticsSkillListParams
skills, err := client.Beta.Organization.Analytics.Skills.List(ctx, skillQuery)

// artifactQuery is an anthropic.BetaOrganizationAnalyticsArtifactListParams
artifacts, err := client.Beta.Organization.Analytics.Artifacts.List(ctx, artifactQuery)
```

`Skills.List` sends GET /v1/organizations/analytics/skills and returns pages of `anthropic.BetaAnalyticsSkillActivity`. `Artifacts.List` sends GET /v1/organizations/analytics/artifacts and returns pages of `anthropic.BetaAnalyticsArtifactActivity`. The page type in both cases is `*pagination.PageCursor[...]`.